# Troubleshooting: a Claude Code mod's saved value changes or goes backward

**Symptom.** With Claude Code open in two terminals on one machine, a value that your mod (a plugin that draws in the interface) saved with `$.store.set` changes unexpectedly, or an update made in one terminal vanishes after you act in the other.

**Cause.** `$.store`, where a mod saves values between sessions, is common to every local session on the machine that runs that mod. Whatever one session saves, another can read or overwrite.

**Check where the new value comes from.** Look at the callback that writes the key, such as a button's `onPress`. If it starts from a copy loaded during the `session.start` event, it knows nothing about what other sessions saved afterward, and its `set` replaces their work.

**Fixes.** There are two, and they apply to different cases:

- When sessions change different items, store each item under its own key.
- When sessions change the same value, call `$.store.get` for that key inside the callback, directly before writing, and derive the new value from what it returns.

In JavaScript, the second fix looks like this:

```javascript
const saved = Number((await $.store.get('count')) ?? 0)
await $.store.set('count', saved + 1)
```

The `?? 0` supplies a default when nothing has been saved under the key.

**If a write still goes missing.** Re-reading lowers the odds of a lost write but cannot rule one out. When the other session's write arrives after your `get` has returned and before your `set` runs, your `set` replaces it.